The address mcp.windsor.ai is where the connector in Windsor.ai's paid social plugin for Claude connects. That plugin, Windsor.ai for Social Ads, covers Meta Ads, TikTok Ads, LinkedIn Ads, Pinterest Ads and Snapchat Ads and is listed in the Claude marketplace. Among the components it includes, the connector pointing at that address is called Windsor Social Ads.